**Using advisor data in in-house tools**

A developer at a wealth management firm maintains several internal applications and has started building AI agents. He wants them to work from what advisors actually know about clients, and he would like to design processes specific to his firm.

Zocks, the AI assistant for financial advisors on the Claude Marketplace, describes an option for this under the heading "Build on it." Firms can connect Zocks client intelligence to their internal tools and AI agents. They can also build their own workflows on the same client data their advisors use every day.

That data comes from client conversations: Zocks says it turns what clients tell advisors into one client profile the whole firm can act on. A workflow that the developer builds on Zocks would therefore run on the same information the advisors rely on.